The Economist - Graphs is a plugin listed in the Claude marketplace on claude.com, where it carries the tagline "Polls, charts & insights". According to its listing, the plugin retrieves data from The Economist's Trump tracker and visualises it. The tracker data that it draws on concerns the president's popularity, and the listing page offers an "Add to Claude" link.